The `Service` value `aws-external-anthropic.amazonaws.com` identifies the AWS service principal that a customer-managed encryption key (CMEK) policy on Claude Platform on AWS lets use your KMS key. In a policy statement, it is written like this:

```json
"Principal": {
  "Service": "aws-external-anthropic.amazonaws.com"
}
```

Take the name only from Anthropic's published documentation. Never substitute a principal name that someone sends you by email or chat.